**Piping a credential into the `ant` CLI**

To hand the `ant` CLI a Claude API credential through a pipe, keep in mind that standard input can carry the credential or the request body, but not both. The credential read consumes the entire stream, so the body's fields must be given as flags on that command. For a bearer token, the flag to add is `--auth-token-stdin`. For an API key, it is `--api-key-stdin`.